Static content first, examples second, guardrails third: that is the order of the finished prompt in Anthropic's car insurance support example for the Claude API, written in Python. The static content is itself three strings, covering general company information, car insurance and electric car insurance. Sample customer conversations follow, and then the list of dos and don'ts.

```python
TASK_SPECIFIC_INSTRUCTIONS = " ".join([STATIC_GREETINGS_AND_GENERAL, STATIC_CAR_INSURANCE, STATIC_ELECTRIC_CAR_INSURANCE, EXAMPLES, ADDITIONAL_GUARDRAILS])
```

The five pieces become a single space-separated string, and its name is `TASK_SPECIFIC_INSTRUCTIONS`.